**Worked Example: Shortlisting Security Products on Claude Marketplace**

Suppose a company holds an Anthropic commitment and its security lead is reading Claude Marketplace, where Anthropic lists Claude-powered products from partners. She matches each task on her list to a listing's own description.

For code and dependencies she finds three candidates. The Chainguard listing speaks of securing the software supply chain through a trusted source for open source, built for engineers and AI agents. Checkmarx says its Claude-powered agents help security and engineering teams find, prioritize, and fix vulnerabilities. Rubrik Code Guardian claims to locate the attack paths in code that matter so they get fixed first.

For operations she notes three more. Tanium Cloud's listing promises real-time visibility and control across every endpoint. Tenable Hexa AI describes automating complex security workflows and transforming exposure intelligence into continuous action. CrowdStrike Charlotte AI says it accelerates outcomes with autonomous intelligence.

Next comes payment. She would like to use a Claude Marketplace purchase, in which an eligible organization puts a portion of its commitment toward eligible products from participating partners. That spend would come from already-approved budget, so she would not have to submit a new budget request. She cannot assume access, though, because buying through Claude Marketplace is in limited preview. Her next step is to select "Request to buy" or ask the company's Anthropic account team whether the organization is eligible.